`Edit(//secrets/**)`, used as a deny rule in the Claude Agent SDK, stops Claude's file tools from writing under the absolute path `/secrets`. Its reach ends there. If Claude runs a script and that script opens files on its own, the script can still write under `/secrets` despite the rule. Closing that gap for sandboxed commands takes two further steps: enable Bash sandboxing, and list the path in the `denyWrite` setting.